**`xhigh` vs `high` on Claude Opus 4.8: when do I use each?**

Both are levels of the effort parameter, which trades Claude's intelligence against token spend. For coding and agentic use cases on Claude Opus 4.8, start at `xhigh` (extra high), which is the best setting for most of that work. `high` balances token usage and intelligence, and it is the recommended minimum for most intelligence-sensitive use cases. So an agent that edits a codebase should begin at `xhigh`, and a task where answer quality matters should generally not drop below `high`. From those starting points, experiment with other levels to tune token usage and intelligence further.